**Team shorthand in a Claude prompt**

*My prompt says "do the usual release notes, same flow as always." Everyone on my team gets it. Claude's smart, so is that enough?*

Intelligence isn't the missing piece; context is. Think of Claude as a brilliant new employee who doesn't know your norms and workflows. "The usual" means nothing on day one, and the more precisely you explain what you want, the better the result. To test the prompt, give it to a colleague with minimal context on the task and ask them to follow it. If they would be confused, Claude will be too.

Your "flow" suggests that order or completeness matters, so write it as sequential steps in a numbered list or bullet points. This advice applies to current Claude models generally.